**What a same-model teammate takes from the lead**

On Claude Code versions before v2.1.186, teammates displayed in split panes did not receive the session effort of the lead, the session that coordinates an experimental agent team. From v2.1.186, split-pane teammates follow the general default. Under that default, any teammate using the same model as the lead inherits the lead's effort level.